# Code Review: Attaching a Custom Agent Skill to a Messages API Request

A teammate submitted this Python call to the Claude API. It is meant to load a custom Agent Skill, which is a folder of instructions, scripts, and resources that the team uploaded through the Skills API.

```python
response = client.messages.create(
    model="claude-opus-5-6",
    max_tokens=4096,
    container={
        "skills": [{"type": "anthropic",
                    "skill_id": "skill_01AbCdEfGhIjKlMnOpQrStUv",
                    "version": "20251013"}]
    },
    messages=[{"role": "user", "content": "Build this week's report"}],
)
```

**Comment 1: wrong `type`.** A generated ID like `skill_01AbCdEfGhIjKlMnOpQrStUv` belongs to an uploaded Skill that is private to our workspace. Its `type` must be `custom`.

**Comment 2: wrong version format.** `20251013` is a date-based version, the style used by Anthropic's pre-built Skills. A custom Skill takes a version ID like `skver_01AbCdEfGhIjKlMnOpQrStUv`. The value `latest` works for either source. The field may also be omitted, since only `type` and `skill_id` are mandatory.

**Comment 3: no code execution tool.** Skills run in the code execution environment, so that tool has to appear in `tools`, and the model has to support it.

The corrected call:

```python
response = client.messages.create(
    model="claude-opus-5-6",
    max_tokens=4096,
    container={
        "skills": [{"type": "custom",
                    "skill_id": "skill_01AbCdEfGhIjKlMnOpQrStUv",
                    "version": "skver_01AbCdEfGhIjKlMnOpQrStUv"}]
    },
    messages=[{"role": "user", "content": "Build this week's report"}],
    tools=[{"type": "code_execution_20250825", "name": "code_execution"}],
)
```

**Note for later:** if the team adds more entries to the `skills` list, keep in mind that one request holds at most 20 Skills.